**I already signed in to Claude in Excel, but Word is asking me again. Shouldn't one login cover all of Office?**

Not always. An Office app or Office account that has storage of its own needs its own sign-in to the Claude for M365 add-in.

Whether Excel and Word have separate storage depends on the platform. On macOS each Office app has its own storage, and on Windows two Office apps can have separate storage. Windows also splits the add-in's store by signed-in Office account, so a different Office account with its own storage needs a sign-in too. Sign in from Word when prompted.